After inheriting a vendor file from a colleague, an attorney sees that the review names three approvers, yet the folder holds no routing drafts at all. She wonders whether the status check should simply be skipped.

The stakeholder-summary skill in the commercial-legal plugin of Anthropic's claude-for-legal repository keeps the check. Its reconciliation compares N, the approvers the review named, with M, the drafts produced by the `escalation-flagger` skill. If approvers were named and no drafts are in the folder, Claude is told to treat the count as M = 0 and list all N as unrouted. In the skill's words, "That is the finding."

For her file, the block opens like this, followed by one line per approver:

```markdown
**Escalation status:** 0 of 3 escalation targets routed. The following have not been routed and require action:
```